**`claude-3-5-haiku@20241022`**

`claude-3-5-haiku@20241022` is the form of the Claude Haiku 3.5 model ID used on Claude Models on Google Cloud (Google managed), where that model is retired. A migration to Claude Haiku 5.5 on that platform makes this substitution:

```text
before: claude-3-5-haiku@20241022
after:  claude-haiku-5-5
```

Amazon Bedrock is handled separately. Code running there should take the Claude Haiku 5.5 model ID that is listed for Amazon Bedrock.